# Comparison: Praxis AI's digital twins and generic chatbots

Anthropic's case study on Praxis AI sets the company's product against generic AI tools on one measure, student engagement.

| Kind of assistant | Reported student engagement |
|---|---|
| Praxis professor digital twin | 75% |
| Generic AI tool or chatbot | 14% |

The 75% refers to students who regularly interacted with their AI teaching assistants.

**What a digital twin is.** Praxis, a small North American education company headed by CEO David James Clarke IV, creates an AI-powered twin of a professor using Claude in Amazon Bedrock. The twin works as a virtual teaching assistant. It offers personalized support around the clock to students in higher education and eases the burden on faculty.

**How the underlying model compared.** Praxis also tested models against one another, and it made Claude 3.5 Sonnet its default. Clarke said that in testing Claude distinguished itself by maintaining context and by giving nuanced, educational responses.

**How personalization coexists with privacy.** The case study says that anonymizing student information while still delivering personalized support was crucial for maintaining academic integrity. Clarke stated that all student identity information is anonymized. He added that all institutional IP is protected, including the content that Praxis uses for retrieval-augmented generation. Amazon Bedrock supports this with secure instance "vaults" for user privacy and institutional IP, along with secure API authentication, SSO authorization and protected data processing.